**Why the Inference hooks endpoint looks shortened or blank in the compliance feed**

The Claude Compliance API does not reveal the full address to which Inference hooks delivers prompts, responses and files or their details. An entry shows just the scheme and host, such as `https://hooks.example.com`, with port, path and query always dropped. A blank value has two possible causes: the address could not be displayed safely, or the activity predates the restriction to scheme and host. This value is the `webhook_url` field of the `inference_hooks_config_updated` activity in `GET /v1/compliance/activities`.